Mechanics at an auto parts counter describe a broken component, and a Claude API assistant names the replacement part number. The shop wants quicker answers, but a wrong part means a return trip. The developer has an eval, a scored set of test cases, and must decide how much accuracy speed may cost.

`/claude-api latency-optimize` asks "How much can quality drop?" with two levels. "No drop", the default, tests every change that fits and keeps only those that score at least as well as today on the eval, allowing for normal run-to-run noise. "Allow a quality drop" also keeps faster changes that score lower, as a smaller model or lower effort might.

For the parts counter, "No drop" fits. It doesn't bar a change from testing, so a smaller model can still be tried and is kept if its score holds.